**Worked example: reviewing a peer comparison before delivery**

Suppose a user uploads a CSV of competitor data and asks Claude for a peer comparison deck. Claude is following the `competitive-analysis` skill from the Market Researcher agent plugin in Anthropic's financial-services GitHub repository. That skill requires a quality checklist before finishing, with four categories: prompt fidelity, data consistency, layout and content. This illustration follows a few of the data consistency and content items.

**A margin that differs between slides.** The CSV lists Company A's margin as 7.5%. The comparison slide shows 7.5%, while the deep-dive slide shows 8%. Two data consistency checks fail here. The same metric has to show the same value on every slide it appears on, and the deck has to keep the source's decimal precision. Setting both slides to 7.5% satisfies them.

**A recomputed growth rate.** The file gives Company B's growth as +35%, but the draft carries a figure worked out again from revenue numbers. The checklist says source-file values are to be extracted directly, not recalculated, so +35% goes back in.

**A topic title.** One slide, whose title the user did not specify, is headed "Growth". The content checks require titles that state insights, not topics. With Company A at +26% and Company C at +22%, a heading such as "Company B is growing fastest at +35%" states a finding.

**A pictured chart.** The growth chart was placed as a static picture. The content category says charts must be real chart objects, so it needs rebuilding as one.